The MCP server (TypeScript) × Claude Managed Agents quickstart lives in `managed-agents/mcp-server-typescript` in the anthropics/claude-quickstarts GitHub repository. It is a server for MCP, the protocol through which clients such as Claude Desktop call external tools, and it exposes Managed Agents session primitives as tools. Its README describes it as a thin wrapper around the Managed Agents Sessions API, with nine tools in total.